Developers who want an example of analyzing financial data through chat, with interactive visualizations alongside Claude's answers, can find one in Anthropic's claude-quickstarts repository on GitHub. The project is written as a Next.js application and is called the Claude Financial Data Analyst. Its code sits in the folder named `financial-data-analyst`, next to other quickstarts such as the Customer Support Agent and the Computer Use Demo.